A permission prompt in Claude for M365 counts as more sensitive when it displays a tool's input, carries a security warning, or lists a mailbox search or a destructive or security-flagged operation. Anthropic receives that classification along with the button layout, the visible share of the heading and buttons, and pixel ranges for the heights of the pane and of the conversation. The prompt's wording is never part of it, and no other metric or usage event carries the heights. These fixed values sit on the metric that counts permission prompts shown in the conversation.